**Code review: a Claude API request body pointed at the Google managed offering**

A pull request moves a service from Claude Models on Google Cloud (Anthropic managed) to Claude Models on Google Cloud (Google managed). The author changed the host but kept building these request body fields:

```json
{
  "model": "claude-haiku-4-5-20251001",
  "stream": true
}
```

The code also still sends an `anthropic-version` header. That format suits the Anthropic managed offering, which serves Claude API endpoints (`/v1/{endpoint}`) and takes requests in the same format as the Claude API. The Google managed offering uses Agent Platform prediction endpoints, so four changes are needed.

**1. Move the model into the URL.** On the Google managed offering, `model` is part of the path, which contains `.../publishers/anthropic/models/{model}`.

**2. Move the version into the body.** The Google managed format carries the version as the body field `anthropic_version`, spelled with an underscore, where the Anthropic managed format uses the `anthropic-version` header.

**3. Stream through the streaming endpoint.** Setting `"stream": true` is how the Anthropic managed offering streams. The Google managed offering has a separate `:streamRawPredict` endpoint for streaming. Its URLs end in either `:rawPredict` or `:streamRawPredict`.

**4. Fix the model ID.** Claude Haiku 4.5 is earlier than Claude 4.6, so its ID differs between the offerings. The Google managed form swaps the hyphen before the snapshot date for `@`, giving `claude-haiku-4-5@20251001`. A Claude 4.6 or later model would need no such edit, because those models keep their Claude API IDs on both offerings.

The corrected streaming path ends like this:

```text
.../publishers/anthropic/models/claude-haiku-4-5@20251001:streamRawPredict
```